**Turning off spoken conversations with Claude across an organization**

An organization on the Enterprise plan may prefer that its members not use two-way spoken chats with Claude. The route for this is a request to Support, made by an Enterprise owner. The feature to name in that request is voice mode, the beta option in the Claude mobile, desktop, and web apps where a user speaks to Claude and listens to its responses.